"It doesn't work," a junior developer writes to his team lead about the app he is building to run inside Zoom. The lead has ten minutes and needs to know what to ask before guessing at a cause.

The forum checklist in the Zoom Apps SDK skill of the Zoom plugin for Claude, "Forum-Derived Top Questions (Zoom Apps)", lists three fast routing questions to ask first:

1. **Running context.** Where is the app running: `inMeeting`, `inMainClient`, `inWebinar`, `inImmersive`, or another context?
2. **SDK loading style.** Is the Zoom Apps SDK loaded through an NPM import, or from the CDN, which exposes it as `window.zoomSdk`?
3. **Marketplace configuration.** What is set for the domain allowlist, the scopes and the required capabilities?

The answers point toward specific failures. A blank panel often traces back to the allowlist, and a redeclaration error belongs to CDN loading.